A freelance programmer's script for a yoga studio crashes on certain Zoom calls: the request is accepted, but the code fails while trying to read an empty reply as JSON. Some Zoom REST API endpoints return 204 No Content, a status that comes with no body to parse. The Zoom plugin's authentication-flows guide, in Anthropic's knowledge-work-plugins repository, accounts for this in the `request` method of `ZoomS2SAuth`, its token manager class for Server-to-Server OAuth. The Node.js version checks the status code and returns null:

```javascript
// Some endpoints return 204 No Content
if (response.status === 204) return null;
return response.json();
```

The Python version checks whether the response has any content and returns None when it has none:

```python
return response.json() if response.content else None
```

Code that calls `request` should be ready for null or None as a result.